For earlier models (the package README names no versions), the anthropics/commerce-agents merchant agent on the Claude Agent SDK is grounded by the host. The reads called for by the grounding rules are run in advance and attached to the message, and a change request that ends without staging anything triggers a second pass carrying the staging reminder. The turn ends on its chips through a post-tool-batch hook, except on an older CLI, where a closing line from the model takes that role. The grounding and reminder steps live in `run_turn` of `merchant_agent_sdk`.